A logistics company runs its own server for shipment-tracking agents and has to tell that server where to send model calls. The team already buys cloud services elsewhere and also operates an internal proxy for model traffic.

Self-hosted Claude Managed Agents handles this choice through the inference provider, the service that answers the server's model calls. The `inference.provider` setting names it with one of five values:

- `anthropic`, which is the Claude API
- `bedrock`
- `vertex`
- `foundry`, for Microsoft Foundry
- `gateway`, which is your own model gateway and has an additional `format` setting

The internal proxy would correspond to `gateway`. Some features depend on which value is chosen, so the team should compare support first. If the company doesn't yet have access to self-hosted Claude Managed Agents, it requests access by contacting its Anthropic account team.